Where does a background worker get its permission to call Claude? The developer of a used-bookstore cataloging tool has created a service account for the worker, which writes blurbs from scanned covers, and is hunting through her workspace for a place to add it.

For Claude Models on Google Cloud (Anthropic managed), the Claude API run by Anthropic and reached through a Google Cloud project, access comes from IAM roles, and those are granted on the project itself. One `gcloud` command binds the role to the service account:

```bash
gcloud projects add-iam-policy-binding my-project-id \
  --member="serviceAccount:my-app@my-project-id.iam.gserviceaccount.com" \
  --role="roles/claude.user"
```

She swaps in her own project ID and service account address. `roles/claude.user` fits because it covers sending messages, while `roles/claude.viewer` is read-only. As the grant sits on the project, it applies to every workspace in that project.